**Setting `GOPRIVATE` in a Claude Code cloud environment's setup script**

`GOPRIVATE` is set in a Claude Code cloud environment through the setup script, which runs before Claude starts working. Add this line with the Go module's host, placed above any line that downloads modules:

```bash
go env -w GOPRIVATE=go.example.com
```

Commas separate multiple hosts. Include only trusted hosts, because Go skips `sum.golang.org` verification for them. If the environment's environment variables also define `GOPRIVATE`, add the hosts there too, because the environment variable overrides the value that the setup script sets.